**Getting a pile of local files in front of Claude**

Mei, a founder selling scheduling software to dental clinics, has saved a rival's pricing page as a PDF and downloaded its datasheet. Her positioning doc and last quarter's slides are elsewhere on her laptop. She wonders how to hand all of it over and where the results will end up.

In Claude Cowork, a working folder on her machine handles both. Mei drags the files into one folder, for example:

```
Competitive / Acme
  acme-pricing-page.pdf
  acme-datasheet.pdf
  positioning-v7.docx
  comparison-Q1.pptx
```

She then gives Claude access to that folder in the Claude desktop app. Claude reads the competitor's pricing page and datasheet, her positioning doc and the earlier deck from it. When the competitive comparison is done, Claude writes the new PowerPoint deck and the Excel matrix back into the same folder.